**Q: So I've pulled down an eligibility list file from the Claude API's beta User Profiles endpoints. Is there something I should check before trusting my copy?**

Check two things: its length and its hash. After downloading from `/v1/user_profiles/eligibility_lists/{eligibility_list_id}/content`, compare the copy's length with the version's `file.size_bytes` and the copy's SHA-256 with the version's `file.sha256`. If either one differs, download the file again. In Python, with `data` as the downloaded bytes and `file` as the version's `file` object:

```python
import hashlib

def copy_matches(data, file):
    return (
        len(data) == file["size_bytes"]
        and hashlib.sha256(data).hexdigest() == file["sha256"]
    )
```

A `False` result calls for another download. The download endpoint is available only to platforms that Anthropic has approved for this.